A property-management startup drafts replies to tenants about lease terms and late fees. Its code holds a hand-kept list of models "that can reason first," and any model missing from the list is routed around the harder questions. Each new release means another edit to the list.

Claude Platform makes that list unnecessary. Thinking, in which Claude works through a problem before it writes the answer, is available on every Claude model. The supported models include `claude-haiku-4-5-20251001`, `claude-sonnet-5-6` and `claude-opus-5-6`.

Two things do differ from model to model: whether thinking is on by default, and which values the Messages API `thinking` field accepts. When the team adopts a new model, the check worth making is that model's default and accepted values, so that a `thinking` setting isn't copied across blindly.